Searches through a newspaper's photo archive take a long time, and the newsroom developer who built the MCP tool hears that editors can't tell whether it has stalled. He also lacks a record for debugging. Anthropic's mcp-builder Python guide (anthropics/skills repository) addresses both through `Context`, the object FastMCP injects into a tool that declares a `ctx: Context` parameter. It lists `ctx.report_progress(progress, message)` for reporting progress during long operations, and `ctx.log_info(message, data)`, `ctx.log_error()` and `ctx.log_debug()` for logging. The guide's example awaits these calls around the search:

```python
await ctx.report_progress(0.25, "Starting search...")
await ctx.log_info("Processing query", {"query": query, "timestamp": datetime.now()})
results = await search_api(query)
await ctx.report_progress(0.75, "Formatting results...")
```

Progress is reported at 0.25 before the search and at 0.75 once results arrive.